**itinovo CRM plugin: departures, numbers, emails and accounting**

Beyond quoting and supplier work, the itinovo CRM plugin from the Claude marketplace covers several operational and administrative tasks on itinovo, a CRM for travel agencies, tour operators and DMCs. Its listing says users can review the week's departures and prepare their documents, review the agency's numbers, record a client's emails on the booking, and enter a period's invoices and payments into the accounting software.